Warehouse trainers at a retail chain want new hires to photograph a packed carton and get feedback on the label placement. The company uses Claude on Microsoft Foundry, and the architect has sketched two designs: direct Messages API calls, or a session in Claude Managed Agents.

The first design is the one Microsoft Foundry lists. Claude vision is available there for all models through the Messages API, with no platform-specific note restricting the image source or size. The app sends each carton photo as an `image` content block in the user message, ideally ahead of the text that asks for feedback.

Microsoft Foundry has no Managed Agents entry for vision. If the agent design is essential, the platforms listing vision in Managed Agents are the Claude API, Claude Platform on AWS, Claude Models on Google Cloud (Anthropic managed), and Amazon Bedrock (base64 sources only).